# Questions and answers: trying an Opus model for one Claude Code session

**I want to run Opus 4.8 once in the terminal without setting a permanent default. What should I use?**
Use the `--model` flag. Start a fresh terminal session and give the flag the model's ID when you launch Claude Code:

```
claude --model claude-opus-4-8
```

The model applies to the current session only.

**Which Opus models can I name this way?**
Claude Code supports six. Their IDs are `claude-opus-5-5` for Opus 5.5, `claude-opus-5` for Opus 5, `claude-opus-4-8` for Opus 4.8, `claude-opus-4-7` for Opus 4.7, `claude-opus-4-6` for Opus 4.6 and `claude-opus-4-5-20251101` for Opus 4.5.

**Is the flag limited to Opus?**
No, it accepts the ID of any model that Claude Code supports. A single session on Haiku 4.5 starts like this:

```
claude --model claude-haiku-4-5-20251001
```

**How does the flag relate to the other methods?**
It is one of three. The `/model` command makes an instant change from inside a session, `--model` makes a one-time change for a single terminal session, and the `ANTHROPIC_MODEL` environment variable establishes a permanent default for terminal sessions.

**What if I use Claude Desktop?**
A Claude Code session begins either by running `claude` in a terminal or by opening the "Code" tab in Claude Desktop. The `--model` flag applies to terminal sessions, so in the "Code" tab you type `/model` and choose from the menu.